# Pull request: carry tool changes through compaction automatically

**Background.** Our build agent on the Claude API adds and withdraws tools mid-conversation with `tool_addition` and `tool_removal` blocks in `role: "system"` messages. It also uses on-demand compaction (beta `compact-2026-09-04`), which swaps old messages for a signed `compaction` block. Until now the agent lost its added tools whenever the messages that added them were summarized.

**What changes**

- The compaction request now also sends the `inline-tools-2026-09-15` beta header. That makes the block record the net tool changes of the summarized messages in a `tool_changes` field.
- The block is stored and replayed unmodified, and every request that includes it sends `inline-tools-2026-09-15` too. Both are required for the changes to carry over.
- Re-declaration now branches on the field:

```python
def needs_tool_redeclaration(block):
    return "tool_changes" not in block
```

A block with `tool_changes` brings the tool changes along, so we re-declare none. Blocks saved before this change lack the field and carry nothing. For those, the summarized additions and removals stop applying once a request adopts the block, and we repeat them in a `role: "system"` message directly after that request's new `user` turn.

**What stays manual**

The field covers tools only. Text instructions from summarized system messages, such as our "run tests before committing" rule, still lapse at adoption. They are restated in the same position on the first adopting request, and that message is left in place afterward.

A per-message effort level from the summarized range is dropped as well. Until a later message sets one, the top-level `output_config.effort` governs, or the model's default if it is absent.